After a copywriter at a furniture retailer shortened the style guide that goes to Claude with every product description, the developer sent the new text for counting and expected to learn how much had been saved. Only the new total came back.

The Claude API's `count_tokens` endpoint (`POST /v1/messages/count_tokens`) is stateless, meaning it keeps nothing from earlier calls. Comparing two versions therefore takes two calls, one for each version, followed by a subtraction. With the Anthropic Python SDK:

```python
from anthropic import Anthropic

client = Anthropic()
def count(text: str) -> int:
    return client.messages.count_tokens(
        model="claude-opus-5-6",
        messages=[{"role": "user", "content": text}],
    ).input_tokens

old = open("style_old.txt").read()
new = open("style_new.txt").read()
print(count(new) - count(old))
```

A negative result means the new version uses fewer tokens. Counts are model-specific, so both calls use the inference model's ID, `claude-opus-5-6` here.